**I rebuild Claude Tag Bundle attachments from the Activity Feed by counting bound and unbound events. After we removed a Slack channel, my table still shows its Bundles attached. Where did the unbound events go?**

They were never recorded. Removing a channel from Claude Tag does detach its Bundles, but the feed doesn't emit `ccr_agent_proxy_profile_unbound`, or any other event, for each Bundle. What marks the removal is `ccr_agent_deleted`.

Update your logic so that `ccr_agent_deleted` clears every Bundle attachment for that channel. The agent ID (the feed's ID for the channel) is in `agent_id` on the deletion event and in `scope_id` on bound events. The Claude Tag API is in beta for Claude Enterprise organizations only.